The OAuth app is the starting point for supporting sign-in with Claude, a feature that is in beta. You create it in the Claude Console, where the work has three parts: picking a client type, creating the app itself, and setting up client authentication. The sign-in code that uses the app comes next. Testing follows the code, and publishing is the last of the six steps.